To build a timeline view for a museum exhibit planning agent, a developer needs to find each moment when the fast model got guidance from a stronger one, and to match each request for guidance with its answer.

With the Messages API advisor tool (beta header `advisor-tool-2026-03-01`), a successful consultation of the advisor model by the executor model puts two blocks into the assistant's content. A `server_tool_use` block named `"advisor"` comes first, and an `advisor_tool_result` block follows it. With Claude Opus 4.8 as the advisor, which returns plaintext, they look like this:

```json
[
  {"type": "server_tool_use", "id": "srvtoolu_abc123", "name": "advisor", "input": {}},
  {
    "type": "advisor_tool_result",
    "tool_use_id": "srvtoolu_abc123",
    "content": {"type": "advisor_result", "text": "Fix the visitor route before choosing objects..."}
  }
]
```

The timeline can pair them by matching `tool_use_id` to the first block's `id`. The advice lives in `content`, and some advisor models return it encrypted.